# Worked example: moving a batch extraction job to Claude Sonnet 5.6

A team extracts product fields from catalog text with batch requests to the Claude API. The job uses structured outputs, in which the response is meant to follow a schema that the developer supplies. It runs on Claude Sonnet 5.5 and sends the `output-300k-2026-03-24` beta header. The team makes three changes for `claude-sonnet-5-6`.

**1. Clean the schema.** One property is defined like this:

```json
"color": {"type": "string", "nullable": true}
```

The `nullable` keyword isn't part of JSON Schema. Claude Sonnet 5.5 let the job run with it, but Claude Sonnet 5.6 answers most nonstandard keywords with a 400 error, both for structured outputs and for strict tool use. The team removes `nullable` and scans the rest of the schema for other nonstandard keywords to remove or replace.

**2. Bring the output limit down.** The beta header raises the output limit for batch requests on Claude Sonnet 5.5. On Claude Sonnet 5.6 it does nothing, so any request whose `max_tokens` exceeds the standard limit returns an error. The team lowers `max_tokens` to fit within the standard limit. Thinking counts toward that value on Claude Sonnet 5.6, so the team checks its longest extractions against it.

**3. Check the stop reason before parsing.** The old job parsed every result as JSON immediately. In rare cases a Claude Sonnet 5.6 response doesn't match the schema, and it can then carry the stop reason `schema_enforcement_failed`, a value that Claude Sonnet 5.5 never returns. The new logic, in pseudocode:

```text
if stop reason is schema_enforcement_failed:
    handle the failure
else:
    parse the JSON
```

On Amazon Bedrock, such a mismatch arrives as an error instead of this stop reason. Applications with strict tool use need the same check before they run a strict tool call.